**`workspace_role` in Add Workspace To Service Account**

The `workspace_role` body parameter of Add Workspace To Service Account, a beta Claude API method, has the type `BetaNoBillingWorkspaceRole`. It sets the role of the service account in the workspace and accepts four values:

- `workspace_admin`
- `workspace_developer`
- `workspace_restricted_developer`
- `workspace_user`

The `workspace_billing` role is absent from this list because service accounts cannot hold it.